**Grepping our config for the Claude Opus 5.6 → Claude Fable 5.2 move, I found `claude-opus-5-5` listed as the fallback model. It isn't the primary, so leave it?**

Change it. A fallback model is the one that re-runs a request the primary declines, and Claude Fable 5.2 has its own set of permitted fallback targets. When you migrate from Claude Opus 5.6, a fallback that names `claude-opus-5-5` has to be replaced with one of those permitted targets. More generally, an explicit `fallbacks` list on a Claude Fable 5.2 request should name only models from that set. So this migration touches two model names in your config: the primary, from `claude-opus-5-6` to `claude-fable-5-2`, and the fallback.